An administrator who wants a hook to inspect what a subagent reports back during a task in Claude Desktop on 3P might attach it to the tool call for that subagent. That approach doesn't deliver the report. What arrives in tasks is the start of the subagent, and this is the behavior of a `PostToolUse` hook when its tool is `Agent`.